**Q: In the structure-based method of Anthropic's pdf skill, what exactly is Claude looking for in the extracted data?**

That method is Approach A (Structure-Based Coordinates) in the anthropics/skills pdf skill, used for non-fillable PDFs with extractable text labels. Claude is told to read form_structure.json, the output of `extract_form_structure.py`, and identify four things:

- **Label groups:** adjacent text elements that form a single label, such as "Last" + "Name".
- **Row structure:** labels with similar `top` values belong to the same row.
- **Field columns:** entry areas start after the label ends, so x0 = label.x1 + gap.
- **Checkboxes:** their coordinates are used directly from the structure.